**Q: I figured the Descript plugin for Claude could only caption in English, or maybe a handful of languages. Is that the case?**

It covers far more than a handful. Descript's listing in the Claude marketplace says the plugin can add captions to any video and translate subtitles into more than 60 languages. One of the example prompts on the listing is "Add Spanish subtitles and export the SRT file," which combines translation with exporting the subtitles as an SRT file.